# Version guide: how `/model` differs across Claude Code releases

Teams whose machines run different Claude Code versions can see `/model`, the command that switches models and opens the model picker, behave differently. These are the boundaries to check.

| Version | What differs |
| - | - |
| v2.1.144 through v2.1.152 | `/model` applied to the current session only, and pressing `d` in the picker saved a default. |
| v2.1.205 or later | Required for `/model` in non-interactive mode with the `-p` flag, where the choice covers the current session only. |
| Before v2.1.206 | Claude Platform on AWS and gateway sessions showed Anthropic list prices in the picker, and a row could show the price of a different model from the one it selected. |
| v2.1.280 or later | On an Enterprise plan, a default saved with `/model` while logged in with a claude.ai account is also recorded on that account. |
| Before v2.1.323 | A switch could be refused with `so organization-managed PreModelSwitch hooks could not be checked`. |

Several common reports trace back to this table. Someone who remembers pressing `d` to save a default learned the picker on v2.1.144 through v2.1.152; in current versions `Enter` switches and saves, and `s` switches for the session only. A user whose Claude Platform on AWS picker listed a surprising price was probably on a version older than v2.1.206.

The Enterprise recording has an exception: choosing Default or `opusplan` in `/model` doesn't alter what is recorded. The refusal about PreModelSwitch hooks, which are hooks that run before a model switch applies, is fixed by updating Claude Code. Run `claude update` to upgrade.